**Looking at my outbound traffic, which URL should I expect from the SDK when it calls Claude Managed Agents on Amazon Bedrock? And can I pick any AWS region?**

The SDK client, `AnthropicBedrock` in Python, sends Claude Managed Agents requests to this address:

```
https://bedrock.{region}.amazonaws.com/anthropic
```

Here `{region}` stands for the AWS region. You can't pick just any region: set the `AWS_REGION` environment variable to one where Claude Managed Agents is available. The traffic goes to Amazon Bedrock, since AWS operates and bills this beta offering, and each request is signed with your AWS credentials, which the client finds through the default AWS credential chain.